A sparse practice profile that reflects what's actually true is better than one built from a forced fit. That reasoning governs how a maritime, military justice, tribal court, pro bono panel, academic consulting, amicus-only, public international law or international arbitration practice is handled when the usual categories don't match. Claude is instructed to invite a free-form description, build the profile from it, and mark the template fields that were filled, adapted or left empty because they don't apply. The reasoning and the instruction both come from the cold-start-interview skill of the legal-builder-hub plugin in anthropics/claude-for-legal.